**Blank blue viewer at `:8088/view`**

If the Agent Battle viewer at `:8088/view` shows only blank blue, two steps are prescribed for the Minecraft workshop in anthropics/cwc-workshops. The first is to patch the viewer and restart with `(cd bot && node patch-viewer.cjs) && ./setup.sh --restart`. The second is to hard-refresh the page in the browser (Cmd-Shift-R or Ctrl-Shift-R). The workshop's `cwc-fix` command attributes the symptom to a y<0 bug in prismarine-viewer.